When Claude has checked both the current conversation and the working folder and found no brand guidelines, it turns to the user with three options. The user can run `/brand-voice:discover-brand`, run `/brand-voice:generate-guidelines`, or paste the guidelines in directly. This request is the last step of the guideline search in `/brand-voice:enforce-voice`, a command in the Brand Voice plugin that Tribe AI makes for Claude Cowork.